# Decision guide: resending a failed Claude API Organization request

Three error codes in the Claude API's Organization reference come with advice to retry, and the advice differs. Read the `error_code` value and follow the matching branch.

**Is it `concurrent_membership_change` (HTTP 409)?** Wait, then retry. Another change to the organization's members is underway, and your request should be sent again after that one completes.

**Is it `change_outcome_unknown` (HTTP 503)?** Resend the same request. The first attempt may have saved some of its changes and left others unsaved. A second, identical request finishes the job without repeating anything that was already saved.

**Is it `api_key_requester_unconfirmed` (HTTP 403)?** Resending the same request is safe. The API refused a change to an API key because it could not confirm that the request came from your organization. What state you are left in depends on what you were doing:

- *Updating an API key:* the key did not change.
- *Archiving a service account:* the account is archived, but some of its API keys are not.
- *Removing a user:* the person is still a member, though they may be signed out and some of their API keys may be turned off.

**Does the 403 keep coming back?** When `api_key_requester_unconfirmed` continues, contact Anthropic support and give them the `request_id` from the response.

Of these three codes, the 409 is the one whose retry advice depends on waiting for another change to finish.